**What are the Python SDK methods for reading a Claude Managed Agents session's events, and do I still need my own retry wrapper like I would with raw HTTP?**

There are two, both under the `beta` namespace of the client. `client.beta.sessions.events.stream()` reads events in real time, and `client.beta.sessions.events.list()` reads the paginated event list. Both handle timeout and retry sanely, which is why they are preferred over bypassing the SDK with a hand-written poll loop.

The raw route has a trap. In `requests` and `httpx`, read timeouts apply per chunk and reset whenever a byte arrives, so a trickling response can block a call indefinitely, and you would have to enforce a total deadline yourself.